**Clinical-trial-protocol skill, Step 5: what file comes out?**

One new file, `waypoints/protocol_complete.md`. Step 5, the concatenation step of the clinical-trial-protocol skill in Anthropic's anthropics/healthcare repository, builds it by joining the three partial protocol files from Steps 2, 3 and 4. The result holds the complete clinical trial protocol with all 12 sections, from "1. STATEMENT OF COMPLIANCE" through "12. REFERENCES", and runs to about 5,000-15,000 lines. It is the only file that the step creates. The step's other file changes are updates to two existing metadata files, while the three partial protocol files are preserved.